To let a particular person send direct messages to a Discord bot connected to Claude Code, that person's numeric user ID (a snowflake such as `184695080709324800`) goes into a list as a quoted string. DMs from anyone missing from the list are handled according to a separate policy setting, for example `"pairing"`, which replies with a code and drops the message. In the `access.json` of the Discord plugin (anthropics/claude-plugins-official), the list is the top-level `allowFrom` and the policy is `dmPolicy`.

```jsonc
"dmPolicy": "pairing",
"allowFrom": ["184695080709324800"]
```